Mei operates an LLM gateway for a travel booking company. Developers set `ANTHROPIC_BASE_URL` to it and request a custom model name, `coding-model`, which she forwards to Amazon Bedrock. Bedrock rejects some of those requests over fields she never asked for.

Those developers are using the Anthropic Messages format, in which Claude Code treats the gateway as the Claude API. For a model ID it doesn't recognize, such as a gateway alias, it sends everything current Claude models accept on the Claude API, including adaptive reasoning, effort, and context management. An Amazon Bedrock or Google Cloud's Agent Platform upstream can reject those fields.

Mei has two routes. Her gateway can bridge the difference itself, or it can expose Bedrock's own format. In that format, Claude Code uses a fixed thinking budget for unrecognized IDs and omits the effort and context management fields.